Identifying potential therapeutic drug targets and prioritising them in a systematic way is the work supported by a tool whose connector appears in the Claude marketplace. To support it, the tool brings together publicly available datasets, from which associations between targets and diseases are both built and scored. The connector's marketplace listing, titled Open Targets, makes these claims and calls the tool comprehensive. That tool is the Open Targets Platform.